**After a mid-stream fallback, read the later value**

A streamed Claude API response that goes through a mid-stream fallback reports on your thinking blocks in its final `message_delta` event, and that version is the one to act on. In streams without a fallback, look inside the `message` of the `message_start` event. In both places, the report of dropped or invalid thinking, available for models that support thinking when you send the `thinking-binding-controls-2026-08-01` beta header, is the `input_transformations` array.